**Q: I turned on `externalEditorContext` in Claude Code. Do I need to delete all those `#` lines before saving, or Claude gets its own answer sent back?**

You can leave them. When `externalEditorContext` is `true` in `~/.claude.json`, the buffer that `Ctrl+G` opens in your external editor shows Claude's last response as `#` comments for reference only. Claude Code strips those lines on save and sends only the text under the marker line as your prompt. A buffer looks like this:

```text
# ─── Claude's last response (for reference; removed on save) ───
# I added the retry loop to fetchUser in src/api.ts and a test
# for the timeout case. Want me to wire the same retry into
# fetchOrders?
# ─── Write your reply below this line ──────────────────────────

Yes, and cap it at three attempts.
```

Here the prompt Claude receives is "Yes, and cap it at three attempts."